# What each openshell-policy command depends on

The commands of the `openshell-policy/` demo in anthropics/claude-quickstarts differ in what they need. The demo runs Managed Agents sessions in NVIDIA OpenShell sandboxes whose policies are proved, by a tool called `openshell-prover`, inside a signed boundary called the ceiling.

| Command | Dependencies |
|---|---|
| `make dev && make test` | No API access and no OpenShell |
| `make check` | `openshell-prover` on PATH |
| `make enforce-check` | No API access; it reads the gateway's log |
| `make demo`, `make reviewer`, `agentpolicy stop`/`resume` | The user's API credentials |

The two test commands examine different things. The unit tests execute `../openshell/on-work.sh` for real, but against a stub `openshell`, inside a venv that holds `agentpolicy` and the generated gRPC client. They add `tests/test_real_prover.py` when the prover is on PATH. The optional `make enforce-check` tests the gateway itself: one throwaway sandbox makes four requests, and the gateway's log must show the four decisions a proof predicts. A missing decision means that the gateway is not enforcing what was proved, or that egress from the host intercepts TLS. Retry with `CHECK_URL=http://...` for a plain-HTTP host, and do not trust proofs on that OpenShell version if it fails again.

Credentials change what `agentpolicy resume` can do. Given the same scope as an earlier stop, it lifts the stop, frees the work item left `stopping`, and interrupts the session so that its next message runs. Without API credentials it reports that it is `not checking the Managed Agents API for stuck work items`, and `ant auth login` fixes that.

A Mac whose endpoint security blocks OpenShell's binaries can run the gateway in a Docker container and everything else through `scripts/ops`. In that arrangement the credentialed commands in the table's last row take `OPS_ANT_PROFILE=1`, which `make dispatcher` never takes.